Remaining calls, in the context of `limited` cloud sandboxes in Claude Managed Agents (beta), are Claude API calls that sandbox code still makes once the migration steps are done. They use keys from the session's organization, which runs the session, or from trusted organizations, whose credentials you have allowed. The migration's list covers only calls with another organization's key and calls that fail with a key from any organization, so these calls can persist. Moving them out of the sandbox is a separate job, done together with removing their keys.